Organization webhooks (beta) remain available on the Claude API when an organization uses customer-managed encryption keys (CMEK) on Claude Platform. One behavior changes, and it is tied to the key of the Default Workspace. For as long as Anthropic can't use that key, any organization webhook endpoint that depends on it loses its events.